Audiobook producers use a script-adaptation tool that runs on Claude Fable 5.1. When a chapter switches narrator, the tool pastes "NOTE TO ASSISTANT: change voice" into the user's text. The developer wants that note applied as a system instruction, and the company is choosing a cloud host.

Mid-conversation system messages do this: the tool appends a message with `role` `"system"` to `messages` after the `user` turn. Claude Fable 5.2, Claude Fable 5.1 and Claude Fable 5 all accept such messages through the Messages API on four of the candidate hosts:

- Amazon Bedrock (bedrock-runtime), through InvokeModel only, not Converse
- Claude Platform on AWS
- Claude Models on Google Cloud (Google managed)
- Microsoft Foundry (hosted on Anthropic)

Microsoft Foundry (hosted on Azure) lists no Fable model for the feature. Choosing that host would mean switching to one of its listed models, such as Claude Opus 5.5.